# Design note: why the poll alerts use 60 seconds for runners and 90 for the orchestrator

Both processes in a Claude Code self-hosted environment (public beta on Team and Enterprise plans) poll. The runner executes cloud sessions and makes PollWork calls. The optional orchestrator starts runners as sessions queue and makes PollSpawnHints calls. The sample Prometheus rules give each process a staleness alert and an error-rate alert, all four with warning severity and `for: 2m`.

**Staleness thresholds differ.**

```yaml
- alert: ClaudeRunnerPollStale
  expr: claude_code_self_hosted_runner_last_poll_age_seconds > 60
  for: 2m
- alert: ClaudeOrchestratorPollStale
  expr: claude_code_self_hosted_orchestrator_last_poll_age_seconds > 90
  for: 2m
```

A runner is flagged once it has not polled in over 60 seconds. The orchestrator gets 90 because its poll loop waits on hook execution. Its threshold should sit above `--hook-timeout` plus a margin, which is around 90 seconds at defaults.

The two age metrics also measure different things. The runner's counts from the last successful poll. The orchestrator's counts from the last attempt, whether it succeeded or failed, so it should be paired with `claude_code_self_hosted_orchestrator_connected` to catch failing polls.

**Error-rate alerts have the same shape.**

```yaml
- alert: ClaudeRunnerPollErrors
  expr: sum by (pod) (rate(claude_code_self_hosted_runner_poll_errors_total[5m])) > 0
  for: 2m
- alert: ClaudeOrchestratorPollErrors
  expr: sum by (pod) (rate(claude_code_self_hosted_orchestrator_poll_errors_total[5m])) > 0
  for: 2m
```

Each one sums by pod and triggers on any nonzero failure rate over five minutes. `ClaudeRunnerPollErrors` detects failing PollWork calls, and `ClaudeOrchestratorPollErrors` detects failing PollSpawnHints calls.